**I figured tool calls in the Claude API were basically free speed-wise, so I wrapped even tiny steps in them. Now responses feel slow. Related?**

It could well be. Each tool call costs at least one extra round trip. With a client tool, one your application executes, Claude asks for the operation, your code runs it, you report the result, and only then does the model continue. For lightweight tasks that overhead can exceed the work itself, so tool use doesn't fit where tool-calling latency would dominate a trivial response. Go through your tools and look for steps Claude could answer from text alone. Keep tools where they do something text can't, such as performing a side effect or fetching external data.